To debug odd replies, the developer of an async flight-delay notifier logs the unprocessed response body from each Claude call before using the parsed result. After an upgrade to the `anthropic` Python SDK 1.x, that logging code breaks.

The notifier uses `.with_raw_response`, which gives access to the raw response, and 1.x changes how that object is read. On every raw response, sync or async, `.text` becomes `.text()` and `.content` becomes `.read()`. With an async client, `parse()`, `json()`, `text()` and `read()` must also be awaited. Here `raw` is the result of an async `.with_raw_response` call:

```python
# 0.x
body = raw.text
data = raw.content
message = raw.parse()

# 1.x, async
body = await raw.text()
data = await raw.read()
message = await raw.parse()
```

Sync code uses the same method names without `await`. Type annotations that name `LegacyAPIResponse` must be replaced too, and `pyright` or `mypy` will flag nearly all missed call sites once 1.x is installed.